# Runbook for the team that owns AWS organization policies: an EFS exception request

Use this when a colleague asks you to let Anthropic reach an Amazon S3 bucket for customer-owned storage, part of the Enterprise Frontier Safeguards (EFS) beta. Requests tend to arrive early in a project, because this change often belongs to a different team than the one building the bucket.

1. **Ask how the account was created.** An account made with **Sign up for AWS (new)** belongs to an organization whose policies AWS manages. Its resource control policy (RCP), `ManagedAccountResourceControlPolicy`, contains the statement `DenyAnyoneOutsideMyOrgAndAWS`, so the exception is needed. Read "Managed policies for your organization" in AWS's documentation before trying any edit.
2. **For any other account, inspect your RCPs.** Look for one that denies AWS STS actions to principals outside the organization. If there is none, reply that no change is required and that bucket and KMS key creation can begin.
3. **If one exists, edit the denying statement.** Without the edit, AWS rejects Anthropic's attempts to assume the bucket's IAM roles, whatever their trust policies allow. Put Anthropic's account beside the organization ID:

```json
"StringNotEqualsIfExists": {
  "aws:PrincipalOrgID": "o-exampleorgid",
  "aws:PrincipalAccount": "804820989669"
}
```

4. **Don't duplicate the condition key.** Where `aws:PrincipalAccount` already lists accounts, append `804820989669` to that list.
5. **Record the scope.** The line exempts all principals in Anthropic's account, for every action and resource that the statement covers.
6. **Get confirmation.** The requesting team runs **Test setup** in the Claude Console. While a policy still blocks Anthropic, the test fails at the IAM roles and reports several failed checks.